`io.modelcontextprotocol/subscriptionId` is a key in the `_meta` of a `SubscriptionsListenResult` in Model Context Protocol (MCP) version 2026-07-28. It identifies the subscription stream that the response closes, which lets the client correlate the response with the originating subscription. The same key appears on the stream's notifications. Its value is the JSON-RPC ID of the `subscriptions/listen` request that opened the stream, so it equals the response's `id`.

```json
"_meta": { "io.modelcontextprotocol/subscriptionId": "listen-1" }
```